A business owner with no connected tools can still build a sales pipeline: upload a customer CSV, let web research fill in the rest, receive a ranked list and drafted messages to send manually, and track activity in a spreadsheet. That counts as a real run rather than a fallback failure. Adding Apollo (or Clay) and HubSpot gives the full path, and a Gmail or Microsoft 365 mail connector makes sending possible. These are the connector options of grow-pipeline, a skill in Anthropic's Small Business plugin.